# How to Schedule an Opportunity Search

The grant-rfp-writer skill in Anthropic's Small Business plugin matches how often a place is checked to how fast it moves. Its reference file `opportunity_sources.md` supports the following routine.

**Every day: high-volume commodity feeds.** DIBBS, the Defense Logistics Agency bid board, is the named example. On feeds like this, speed is the entire advantage. When filtering the daily feed, Claude reports how many solicitations survived each stage and why the rest were cut, because the owner will trust the filter only after seeing what it discarded.

**Every week: grants and most contracting.** Grant cycles are slow, and a daily look finds nothing on most days. Grants.gov, which lists federal discretionary grants, can be narrowed by eligibility category, by CFDA or Assistance Listing number, and by agency. For contracting, remember that several agencies post outside or ahead of SAM.gov, the central federal contract opportunity system, so the portals of the two or three agencies that matter to the organization deserve a direct check.

**Also weekly: near-misses.** Show these once a week rather than daily. Patterns in what keeps getting cut carry strategic information. Bonding capacity knocking out many bids each week, for instance, is a business decision to raise with the owner rather than a filter statistic.

**Every quarter: agency forecasts.** Many agencies publish a forecast months before the notice itself. The skill values that lead time above everything else on its list of grant channels, since it is the only way to prepare instead of react, and it says a quarterly review is enough to catch forecasts and get ahead of a solicitation.